Kwame, a recruiter, watches a product manager at the next desk ask Claude to pull a page from the company wiki. Back at his own screen, in the same Claude Enterprise organization, he has no way to do it. He signs out and in again, and nothing changes.

This pattern points to the role gate. A connector gives Claude access to another application, and the wiki connector is clearly available in the organization, since the product manager uses it. The role gate controls whether a particular group's role includes that connector. When it is closed for a member's group, other groups can have the connector while that one doesn't. Kwame can't open this gate himself: an Owner or Primary Owner sets it by scoping the connector to the recruiting group. After that, by default, Kwame still has to connect his own wiki account before Claude can use it.